**Java SDK: `client.beta().messages().thread(...)`**

`client.beta().messages().thread(...)` creates the message thread helper in Anthropic's Java SDK, release 3.2.0 or later. It takes a `ThreadCreateParams` object assembled with `ThreadCreateParams.builder()`. The helper manages a message thread, the beta Claude Messages API feature in which the server keeps the conversation for a short time and later requests contain only new messages. Each turn is sent by calling `send` with a string.

```java
var thread = client.beta().messages().thread(ThreadCreateParams.builder()...build());
thread.send("...");
```